**platform.claude.com/data-controls/retention**

platform.claude.com/data-controls/retention is the Data retention page in the Claude Console. On Claude Platform, it's where you set a workspace's Transcripts and Safety Cases to go to your own bucket under Enterprise Frontier Safeguards (EFS, beta). Select one bucket under **Safety Case and Transcript storage** and that same bucket under **Sealed Safety Data storage**. A different bucket might receive no Transcripts or Safety Cases, even when the save goes through.